**`Context limit reached` in Claude Code**

`Context limit reached` is a Claude Code request error with two forms:

- `Context limit reached · /compact or /clear to continue`
- `Context limit reached · /clear to continue`

Either one appears when the session has reached its context limit. The text after the dot lists the commands that let the session go on: the first form offers both `/compact` and `/clear`, and the second offers `/clear` alone.